The saas-msa-review skill, from the commercial-legal plugin in Anthropic's claude-for-legal repository, examines how a liability cap interacts with its carveouts, the claims left outside the cap. Its example is a $100K cap alongside uncapped indemnity for data breach, IP and confidentiality, which it calls functionally uncapped for the claims that actually arise in SaaS disputes. Claude is told to enumerate what sits above the cap (the carveouts) and what sits below it (what is actually capped), then assess whether the capped surface is meaningful or nominal given that vendor's risk profile.